**Q: What is the Epilepsy Foundation's Sage?**

Sage is the public AI epilepsy assistant of the Epilepsy Foundation, and it is powered by Claude. The Foundation is a nonprofit that serves people with epilepsy across the United States, and its mission is to ensure that no one faces epilepsy alone. Sage draws its answers only from the Foundation's medically reviewed content. When that material doesn't hold an answer, the assistant tells the person so instead of guessing. Anthropic's customer Q&A with David-Alexandre Jost, the Foundation's Chief Technology and Innovations Officer, describes this as a deliberate stance on what AI should do.